An IT administrator at a midsize firm added Box to a settings file last month and never signed in. An associate now asks whether the firm's regulatory tool will claim that the document link works.

The cold-start-interview skill of the `regulatory-legal` plugin (anthropics/claude-for-legal) is written to prevent that claim. It separates two states. A connector listed in `.mcp.json`, the file that declares MCP connectors, is only "available." A connector that is actually responding is "connected." The skill warns that confusing the two "destroys trust."

It therefore tells Claude to test each connector where it can, by calling a simple MCP tool such as a list or search, and to report ✓ only on a successful response. Configuration alone never earns a ✓, so the entry for Box in the file would not be enough.